At a virtual networking event, the organizer wants to reshuffle attendees between small groups every round. The volunteer coding the Zoom Web SDK page realizes that some people will be waiting in the main meeting while others are already sitting in a group, and asks how to tell them apart.

The Zoom plugin's breakout-rooms reference (anthropics/knowledge-work-plugins) recommends checking each user's status before assigning them. Call `ZoomMtg.BreakoutRoom.getUserStatus` with the `userId` and read `attendeeStatus` from `response.result`:

```javascript
// Check before assigning
ZoomMtg.BreakoutRoom.getUserStatus({
  userId: userId,
  success: (response) => {
    const { attendeeStatus } = response.result;
    if (attendeeStatus === 3) {  // IN_BO
      // User already in a room - move instead of assign
    }
  }
});
```

A value of 3, labeled IN_BO, means the user is already in a breakout room. For that attendee, the right operation is a move between rooms instead of an assignment.